`sync_status` is a read-only string on items of the `anthropic_beta_plugin_marketplaces` data source in the Anthropic Terraform provider. It gives the outcome of the plugin marketplace's most recent synchronization: `success`, `in_progress`, `failed_content`, `failed_transient`, `failed_auth` or `failed_limits`. A value the API does not yet name is returned as stored. The attribute stays null until a synchronization is first attempted, so it is always null for a `manual` marketplace, one whose Plugins are uploaded.